Atlan is a data catalog plugin for Claude Code, listed in the Claude plugin marketplace on claude.com. It connects Claude Code to a user's own Atlan data catalog. Once the connection is in place, the user can search, explore, govern and manage data assets by writing requests in natural language. The plugin's listing describes this as interacting with "your entire data estate through natural language."